**Q: Our admin says label blocking in Claude checks every file type, so archives and screenshots are covered. Correct?**

No. With sensitivity label blocking, a beta for Claude Enterprise plans, the Microsoft 365 connector checks Word, Excel, and PowerPoint files, PDFs, and MP4 videos for blocked Microsoft Purview labels. Other file types aren't checked, for example text files, images, archives, and email messages saved as files.

Folders are another gap. When Claude moves, copies, or deletes a folder, the files inside it aren't checked.

Some email attachments have no check of their own either. Images, text files, attached emails, and cloud links are covered only by the label on the email that carries them.